**XML tag names in Claude prompts are free-form**

XML tag names used in a prompt for Claude do not have to follow any official XML specification. The person writing the prompt invents them, picking names that describe the enclosed content. For a block of sales data, `sales_records`, `data` and `records` are all acceptable choices. The tags work as delimiters, marking off parts of the prompt so Claude can follow its structure. Among the possible names, the more specific ones generally work better than the generic ones.